At a coffee roaster, the developer of a wholesale-ordering assistant picks a 128-bit AES key already sitting in the company's Azure vault and offers it to Claude Platform. The check rejects it, and he wonders which permission to widen.

Permissions won't help with this cause. Customer-managed encryption keys (CMEK) verification fails on Azure Key Vault when the key is of an unsupported type or is an AES key shorter than 256 bits. The remedy is a different key: create one of a supported type, then add that key instead of the old one.

Should the replacement key fail as well, he looks at the vault's network rules, which can block Anthropic no matter how the key is built. Those rules need to be compared with the vault settings Anthropic needs.